**I'm used to setting `budget_tokens` to control thinking. How do I turn thinking on and size it for Claude Fable 5?**

There is nothing to turn on: Claude Fable 5 uses adaptive thinking, and it's always on. The `budget_tokens` approach you remember is extended thinking, the manual mode on earlier models. Adaptive thinking works differently, in that the model decides for itself how much thinking to do.

Your lever is the effort parameter, which steers that decision. On the Claude API, Claude Fable 5 defaults to an effort of `high`, so a request that leaves effort unset runs at `high`. When porting code from an earlier model, think about which effort level suits the task instead of what token budget to assign.